**Q: I'm evaluating the Taokeh connector for Claude and would like actual tool names. Apart from the ones that create drafts, what does it expose?**

The Taokeh connector links Claude to one company in Taokeh, accounting software for Malaysian small businesses. Its tools include these twelve:

```
ap_aging
ar_aging
asset_register
balance_sheet
bank_reconciliation_report
bank_reconciliation_status
bank_review_queue
business_snapshot
cash_forecast
cash_position
channel_summary
counter_day
```

Three of the names begin with `bank_` and two begin with `cash_`. The connector lists them alongside a set of draft-creating tools such as `create_bill_draft`. None of the connector's tools posts to the ledger, changes a posted document, deletes anything or sends an email.